**Send** and **Queue** are the two ways to submit a comment on a Claude Science result in Claude. **Send** delivers the comment to Claude right away, and **Queue** collects several comments so that they go together. A comment starts from an open figure, table or notebook file: click the part you want to ask about or change, or drag across an area of a figure, and then write. Comments on Team and Enterprise plans need **Artifacts** turned on.